**Q: Is there a recommended way to catch bad mics or flaky Wi-Fi before someone joins a Zoom call in my app?**

Yes. The Zoom plugin, a partner-built Claude plugin in Anthropic's knowledge-work-plugins GitHub repository, includes a use case for this called "Probe SDK Preflight Readiness Gate." It recommends running Zoom's Probe SDK before the user's join or start flow. "Preflight" here means a check that happens ahead of the meeting or session, and its purpose is to detect problems early. The use case names three kinds of issue to look for: device issues, browser issues, and network issues. A faulty microphone falls under the first category and an unstable connection under the third, so both of your examples are covered.